# Worked example: a one-letter answer with a prefill on Claude Opus 4.5

In the Claude Messages API, a prefill is text that the developer writes in an `assistant` message and places last in `messages`. Claude picks up where that text stops. Position is what defines it: an `assistant` message earlier in the list is ordinary conversation history. Developers use a prefill to control how a response opens, for instance to start in a fixed format or to skip a preamble.

This Python SDK request asks Claude Opus 4.5 a multiple-choice question:

```python
message = anthropic.Anthropic().messages.create(
    model="claude-opus-4-5-20251101",
    max_tokens=1,
    messages=[
        {
            "role": "user",
            "content": "What is Latin for ant? (A) Apoidea, (B) Rhopalocera, (C) Formicidae",
        },
        {"role": "assistant", "content": "The answer is ("},
    ],
)
print(message)
```

The prefill stops at the opening parenthesis, right before the letter, so the letter is the first thing Claude Opus 4.5 writes. One letter is all that is wanted, so `max_tokens` is `1`. A longer answer needs a higher value.

Two fields of the response deserve attention. The `text` value is `C`, because the response holds only the continuation and leaves out the prefill. Code that wants the full string `The answer is (C` has to join the two parts. The `stop_reason` is `max_tokens`, since the request cut the response off after one token.

The model choice matters. Claude 4.5 and earlier models accept a prefill unless the model is retired on the platform in use, in which case every request to it fails. All other models answer a prefill with a 400 error. The model alone decides this, and the API version plays no part.